**Switching reasoning off to stretch a food bank's budget**

Volunteers at a food bank hand pantry counts to an agent that enters them in a desktop stock program with Claude Sonnet 4.6. Money is tight, so the developer disabled thinking entirely, assuming that this would be the cheapest way to run the loop.

Anthropic's internal benchmarking points elsewhere. Claude Sonnet 4.6 supports computer use only through the `computer_20251124` tool version, which requires a beta header. With that tool on Claude Sonnet 4.6 and Claude Opus 4.6, an `effort` of `low` uses fewer output tokens than disabling thinking entirely. The reason is that fewer mistakes mean fewer retries.

For this cost-sensitive loop, the developer stops disabling thinking and sets `effort` to `low`. The suggested default on these two models remains `medium`, which has the best accuracy-to-cost ratio.